An error tied to a custom header after moving from 0.x to 1.x of the `anthropic` Python SDK can come from the type of the header's value. Version 1.x raises when that value is a `bytes` object, so it has to become a string before it reaches the SDK. The conversion to apply is `.decode()`:

```python
raw_value = b"nightly"
headers = {"X-Job": raw_value.decode()}
client.with_options(default_headers=headers)
```